A technical writer at a logistics company is drafting internal guidelines for naming Model Context Protocol (MCP) tools. She has found an older design document that lists naming rules and wonders whether she can copy them as the current requirements.

The document is SEP-986, "Specify Format for Tool Names", a Standards Track proposal for MCP that kentcdodds created on 2025-07-16. It reached Final status, and it is preserved as a historical record of the design as it was accepted. Protocol changes made after finalization do not appear in it.

She can use SEP-986 to understand the accepted design and the reasoning behind it. For the rules that her guidelines will enforce, she should consult the current MCP specification and its changelog, which are authoritative for tool name requirements.